**Can the AWS CLI alone mint the JWT that Anthropic's federation accepts?**

*My app code isn't finished, but I have a shell inside the ECS task and want to prove the IAM role and federation rule work.*

Yes. From inside the workload, the `aws` CLI can request the STS web identity token used by Workload Identity Federation for the Claude API. This command captures only the JWT in a shell variable:

```bash
JWT=$(aws sts get-web-identity-token \
  --region us-east-1 \
  --audience "https://api.anthropic.com" \
  --signing-algorithm RS256 \
  --duration-seconds 300 \
  --query WebIdentityToken --output text)
```

`--query WebIdentityToken --output text` reduces the output to the token string. Next, exchange `$JWT` directly with the Claude API at `https://api.anthropic.com/v1/oauth/token` and inspect the response to verify the setup.